The brewer had already said yes to a hops order when the purchasing assistant's process was restarted. Its developer expected the prompt to reappear and wonders whether its absence is a bug.

It is intended behavior of Anthropic's reference custom tool loop for Python on Claude Managed Agents (beta). An approval is a `user.tool_confirmation` event, and the first processed one for a call is the decision. It counts even when an earlier run of the same process sent it, or when another client did. The loop reads the session history on startup and finds the brewer's answer there.

A script with an API key, a Claude API access token or a self-hosted worker's cloud credentials can approve its own call the same way, so keep those out of its reach. Failing that, record the brewer's answer before sending it, and run an `ask` call only if the record allows it.